Thinking support on Claude Platform, by model family:

- **Opus:** `claude-opus-5-6`, `claude-opus-5-5`, `claude-opus-5`, `claude-opus-4-8`, `claude-opus-4-7`, `claude-opus-4-6`, `claude-opus-4-5-20251101`
- **Sonnet:** `claude-sonnet-5-6`, `claude-sonnet-5-5`, `claude-sonnet-5`, `claude-sonnet-4-6`
- **Haiku:** `claude-haiku-5-5`, `claude-haiku-4-5-20251001`
- **Fable:** `claude-fable-5-2`, `claude-fable-5-1`, `claude-fable-5`
- **Mythos:** `claude-mythos-5-2`, `claude-mythos-5-1`, `claude-mythos-5`, `claude-mythos-preview`

On each of these model IDs, thinking lets Claude reason through a problem before it gives an answer.